`CLAUDE_CODE_ENABLE_TODO_TOOLS` is an environment variable that turns on the task-tracking tools in a Claude Code session that doesn't have them by default. Set it to `1` when you start Claude Code:

```
CLAUDE_CODE_ENABLE_TODO_TOOLS=1 claude
```

Those tools matter because the task list, Claude's to-do checklist for multi-step work, fills only in sessions where they are available.